# Decision guide: a 400 or 403 from Create Plugin

You called `POST /v1/organizations/plugins` to upload an organization-owned Plugin, and the Plugins API refused the request. These questions narrow the cause.

**Is the organization eligible?** The Plugins API is limited to Claude Enterprise. It does not cover Claude Platform (Claude Console) organizations, nor organizations that have HIPAA readiness enabled. The accepted credential is an Admin API key holding the `write:plugins` scope.

**Does the body name a specific code?** Look at `error.details.error_code`. Codes particular to this endpoint appear there. Like every method, Create Plugin may also return one of the general HTTP errors, so a 400 or 403 is not always one of the codes below.

**Which code is it?**

| HTTP status | `error_code` |
|---|---|
| 400 | `unsupported_charset` |
| 400 | `cmek_key_disabled` |
| 400 | `cmek_key_network_blocked` |
| 403 | `sandbox_egress_restricted` |

Three codes share status 400, which is why handling should branch on the code and not on the status.

**If it is `unsupported_charset`:** inspect the `Content-Type` header your client sent. It names a character set the endpoint does not take. You have two ways out. Drop the charset altogether, as in `Content-Type: multipart/form-data`, or name one of the three accepted values: UTF-8, ISO-8859-1 or US-ASCII.

**If it is one of the other three:** `cmek_key_disabled` and `cmek_key_network_blocked` both arrive as 400, while `sandbox_egress_restricted` arrives as 403. Record the exact code so that each is reported under its own name and is not mistaken for the charset problem.